An agent that audits spreadsheets for a bookkeeping firm logs the exact `messages` array of every call. It returns thinking blocks on a model with preserved thinking, and its developer needs a safe place to divide a swollen history.

Those logged arrays are ready-made cut points for keep-tail compaction (beta), which summarizes older messages and sends newer ones verbatim after the summary block. Compact exactly one earlier request's `messages`, and keep whatever the history gained afterward. That cut meets the cut-position condition for kept thinking; the remaining conditions still apply. In Python, with `sent` as the logged array:

```python
recent = history[len(sent):]
summary = client.beta.messages.create(
    model="claude-opus-5-6",
    max_tokens=16000,
    system=SYSTEM,
    betas=["compact-2026-09-04"],
    messages=sent,
    compaction={"type": "summarize"},
)
if summary.stop_reason == "compaction":
    history = [{"role": "assistant", "content": summary.content}, *recent]
```

Send the kept messages unchanged, thinking blocks included, and put the beta header on the follow-up request too.